Nobody at a young interior-design company has decided which cloud will host its room-makeover assistant. The lone engineer wants quick, lengthy proposals and an API choice that survives the decision.

Building on the Messages API keeps fast mode (up to 2.5x higher output tokens per second, premium pricing) reachable on every platform that lists the feature. The models differ:

| Platform | Messages API models |
| --- | --- |
| Claude API | Claude Fable 5.2, Claude Mythos 5.2, Claude Opus 5.5; Claude Opus 5 (research preview) |
| Claude Models on Google Cloud (Anthropic managed) | Claude Fable 5.2, Claude Mythos 5.2, Claude Opus 5.6, Claude Opus 5.5 |
| Claude Models on Google Cloud (Google managed) | Claude Fable 5.2, Claude Mythos 5.2, Claude Opus 5.6 |
| Microsoft Foundry (hosted on Azure) | Claude Opus 5.5 |
| Microsoft Foundry (hosted on Anthropic) | Claude Fable 5.2, Claude Mythos 5.2 |

Requests set `speed: "fast"`, except on Foundry, where they omit it and target a `-fast` model's deployment.